Grace maintains internal tooling for a chain of bakeries and uses Claude Code on Amazon Bedrock. Her account has Haiku 4.5 enabled, and she would like it to handle small housekeeping jobs, such as giving each session a title, instead of a larger model.

Claude Code calls these background tasks. On the Invoke API it routes them to the default Sonnet model, because it cannot count on Haiku being enabled in every account or region. Grace can switch them to Haiku by setting `ANTHROPIC_DEFAULT_HAIKU_MODEL`:

```bash
export ANTHROPIC_DEFAULT_HAIKU_MODEL='us.anthropic.claude-haiku-4-5-20251001-v1:0'
```

On a Windows machine, the PowerShell form is:

```powershell
$env:ANTHROPIC_DEFAULT_HAIKU_MODEL = "us.anthropic.claude-haiku-4-5-20251001-v1:0"
```

The value must be a model ID that is available in her account. She changes the `us.` cross-region inference profile prefix if she uses a different region prefix.